**Which plugin covers drug target discovery?**

A university librarian, Tomás, is putting together a resource guide for pharmacology students. A lecturer has asked him to include anything in the Claude marketplace that deals with working out what a new medicine should act on. Tomás needs a name, an address and an accurate one-line description.

The entry that fits is Open Targets, a plugin listed in the Claude marketplace. The address is claude.com/marketplace/plugins/open-targets. For the one-line description he can quote the listing directly: "Drug target discovery and prioritisation platform."

If the guide has room for a second line, the listing also says that the Open Targets Platform supports systematic identification and prioritisation of potential therapeutic drug targets. Tomás should attribute both lines to the marketplace listing, since the description is the listing's own.